**Avoiding leftover volumes and Secrets after GKE removes `v1alpha1`**

Deleting a self-hosted Claude Managed Agents sandbox on GKE can strand its volume or Secret once the `v1alpha1` Agent Sandbox API is gone, if those objects still name their owner by the old version. The remedy is a JSON patch over the PVCs, Secrets, pods and Services in the `cma-sandboxes` release's namespace, here `cma`, that changes the first owner reference from `agents.x-k8s.io/v1alpha1` to `agents.x-k8s.io/v1beta1`. This rewrite of `ownerReferences[0].apiVersion` is step 3 of the `v1beta1` migration.

```sh
for object in $(kubectl -n cma get pvc,secrets,pods,services -o jsonpath='{range .items[?(@.metadata.ownerReferences[0].apiVersion=="agents.x-k8s.io/v1alpha1")]}{.kind}/{.metadata.name} {end}'); do
  kubectl -n cma patch "$object" --type=json -p '[{"op":"replace","path":"/metadata/ownerReferences/0/apiVersion","value":"agents.x-k8s.io/v1beta1"}]'
done
```